**Usage credit expiration**

Usage credits for paid Claude plans (Pro, Max, and Ultra), the purchased balance for work beyond included limits, generally expire 12 months after purchase when bought on or after December 7, 2026. Credits bought before that date don't expire. Expiration dates differ in certain jurisdictions. The Usage page in Settings lists the dates, and Anthropic sends an email before purchased credits expire.